# Worked example: rolling out a new `public_url` for Claude apps gateway

A team runs Claude apps gateway for Claude Code on ECS Fargate, following the AWS example for customer-managed infrastructure (not a supported production deployment). It has settled on `https://claude-gateway.internal.example.com` as `listen.public_url` and also wants Amazon Bedrock traffic off the public path.

**Config.** In `gateway.yaml`, the team sets `public_url`. It creates a `bedrock-runtime` interface VPC endpoint and points the Bedrock upstream's `base_url` at that endpoint. Internet egress stays open, since the identity provider still needs it.

**OAuth client.** Before the first sign-in, the authorized redirect URI becomes `<public_url>/oauth/callback`, here `https://claude-gateway.internal.example.com/oauth/callback`.

**Image.** A `public_url` change on ECS calls for a rebuild, because the config file is copied into the image. The Amazon ECR repository uses immutable tags, and the push goes out under a new `<version>`:

```bash
docker build --platform=linux/amd64 \
  -t "${ACCOUNT_ID}.dkr.ecr.${AWS_REGION}.amazonaws.com/claude-gateway:<version>" .
docker push "${ACCOUNT_ID}.dkr.ecr.${AWS_REGION}.amazonaws.com/claude-gateway:<version>"
```

**Task definition.** Only the `image` tag in `claude-gateway-task.json` changes. The rest stays as it was: family `claude-gateway`, `networkMode` `awsvpc`, `requiresCompatibilities` `["FARGATE"]`, `cpu` `"1024"`, `memory` `"2048"`, and an `X86_64`/`LINUX` runtime platform that matches the `linux/amd64` build. The roles remain `claude-gateway-execution` and `claude-gateway-task`, and the single `gateway` container still exposes port 8080 and logs through `awslogs`. Registering the file produces the new revision:

```bash
aws ecs register-task-definition --cli-input-json file://claude-gateway-task.json
```

**Redeploy.** The team then redeploys the `claude-gateway` service so that its tasks run the new revision.